Creating user profiles and enrollment links for customers who apply to Anthropic for zero data retention (ZDR) requires a Claude Platform vendor to have a suitable organization, most often the same one that serves those end customers. An organization with HIPAA readiness doesn't qualify, and neither does one outside the Claude API. The remaining condition is a setting in the Verification Portal, where the organization must be set to **Customer use**.